**An agent is heading down the wrong path mid-task. Must I write SDK code to redirect it?**

*Our backend creates Managed Agents sessions, and I believed only the application could talk to them afterwards.*

A shell is enough. Run `ant beta:sessions connect <session-id>` from the Anthropic `ant` CLI in an interactive terminal. It loads the transcript so far, then keeps following the session live. From there you have three ways to intervene: send the agent a message, interrupt it, or allow or deny a tool call that is waiting for approval.

One exception applies. When the session has status `terminated`, or has been archived, the command still shows the history, but the view is read-only, so none of those three actions is available.